An unchanged price per token, a default effort lowered from `high` to `medium`, thinking that can't be switched off, and errors by default for edited earlier turns: this set of differences on Claude Sonnet 5.6 applies to one starting point. Effort here means the request parameter that governs how much the model thinks. Messages API code coming from any other model has more steps to work through than code written for Claude Sonnet 5.5 (`claude-sonnet-5-5`), which is the model this list describes.